**Added our marketplace name to `pluginSuggestionMarketplaces` in Claude Code. No suggestions appear. Why?**

Listing the name isn't enough. `pluginSuggestionMarketplaces` is the managed setting that lets a marketplace's plugins appear as install suggestions, and Claude Code honors a name in it only when two things are both true:

1. The marketplace is registered on the machine.
2. The same managed settings declare where it's registered from, either in the `extraKnownMarketplaces` entry for that name or in the `strictKnownMarketplaces` allowlist.

Check both. A marketplace that a developer registered but that your managed settings never declare fails the second condition. The one exception is the official marketplace, for which you can skip the declaration.